A junior developer at a logistics firm has created a Zoom General App, the modular app type on Zoom Marketplace. She now wants Zoom to notify her server when something happens, and she wants a way to check those notifications, but she can't tell where the settings live.

They are in the app's Access tab. According to the App Types reference in the partner-built Zoom plugin for Claude, found in Anthropic's knowledge-work-plugins repository, three things are configured there. The **Secret Token** is used to verify webhook notifications. **Event Subscription** is where webhooks are set up. **WebSockets** provides real-time event connections.

For her goal, she opens the Access tab, configures Event Subscription so that the app gets webhooks, and uses the Secret Token to verify the notifications that arrive. If she wanted a real-time event connection, the WebSockets setting in the same tab would be the one to configure.